**Q: Dozens of our services get tokens from the same Google Cloud identity provider. How does a Linked billing app know which ones are my back end?**

It knows only what you tell it on the app's **Client authentication** tab in the Claude Console. There are two ways to match: a **Subject pattern** that is compared with the token's `sub` claim, or claim conditions under **Advanced match options**. Anthropic's authorization server, `auth.claude.com`, accepts any token from the selected identity provider that matches those settings. If another service's token fits a loose pattern, it is accepted too. Make the pattern or conditions as narrow as your back end allows, then click **Save**. Linked billing is in beta on the Claude API.